**The Delivery column says Failing for my Claude API telemetry destination. Where's the error, and how do I retest?**

Hover over the **Delivery** column on the Claude Console's OpenTelemetry settings page to see the last error.

After fixing the cause, create real activity in a workspace that the destination covers. Any of these works: select the workspace and send a Messages API request in playground, send a Messages API request from your application, or start a Managed Agents session in that workspace. Then look at the Delivery column again. **Healthy** is the status you want, and it can take about a minute to appear.